In the litigation-legal plugin of Anthropic's claude-for-legal repository, the `claim-chart` skill places installment contracts for goods under § 2-612 of the U.C.C. (Uniform Commercial Code). By the skill's account, "substantial impairment of the value of the installment" replaces the perfect-tender rule there, and an aggregate breach requires "substantial impairment of the value of the whole contract." The baseline it contrasts this with is common-law breach or U.C.C. § 2-711, the single-delivery breach framework, and it calls the installment analysis materially different from single-delivery breach.